**Setting up srt on a Windows computer with several accounts**

On a computer that more than one person has an account on, the README of Anthropic Sandbox Runtime (srt) advises leaving the Windows (alpha) profile read grant unapplied, since the grant goes to a machine-wide sandbox group that other local users' sandboxed commands also use. Sandboxing does not depend on it. An existing grant is removed with `srt-win profile forget`, and a new install avoids it with `skipProfileGrant: true` or the equivalent flag:

```
--skip-profile-grant
```